The same Claude API request, with no `thinking` parameter in it, behaves differently depending on the Opus version. Sent to Opus 4.7 or Opus 4.8, it produces no thinking. Sent to Claude Opus 5, it runs with adaptive thinking, because that model treats an absent `thinking` as equivalent to `{"type": "adaptive"}`. Code migrated from Opus 4.8 or 4.7 to Claude Opus 5 thus gains thinking without adding the parameter.